An observability engineer has been emailing teams a monthly survey to learn how much they use Claude. She would rather see activity in the monitoring stack she already runs.

Claude Desktop on third-party (3P), the mode that routes inference through a provider the organization configures, can export session activity to your own OpenTelemetry collector. The export is metadata only by default. Prompt and tool content is available as an explicit opt-in.

Two additions can put text in the collector, and she should plan for them. If skill scanning is turned on, the export also carries records of scan results, and a record's summary can quote the skill or plugin. In Claude Desktop 20.3155.0 or later, the export also carries users' ratings of Claude's replies, with the comments that users type. The export is independent of the crash reports and product analytics sent to Anthropic.